The README of the Valuation Reviewer managed-agent template in Anthropic's anthropics/financial-services repository carries a warning labeled "Not guaranteed." It reads: "LP reports require IR and CCO sign-off outside this agent." The agent stages reporting for limited partners (LPs), but approval from investor relations (IR) and the chief compliance officer (CCO) is not something it provides.